A small news aggregator has a tagging script that nobody has touched in a long time. One morning in late April 2026, every article comes through untagged, and the logs show an error on each call to the Claude API. The script's configuration names this model:

```
claude-3-haiku-20240307
```

That ID is Claude Haiku 3, which was retired on April 20, 2026. Since that date, all requests to the model return an error. The failure comes from the model named in the request, so retrying or rewording the prompt will not bring the tags back.

Anthropic's recommended upgrade is Claude Haiku 4.5. The fix is to point the script at Claude Haiku 4.5 and to search other jobs for the retired ID, because any request that uses it fails too.